The PagerDuty Events API v2 is served from the base URL `https://events.pagerduty.com`, according to the endpoint reference in the `pagerduty-api` skill of the pagerduty plugin in Anthropic's claude-tag-plugins repository. Calls to it carry no `Authorization` header. Authentication comes from the `routing_key` field placed inside the request body, which for `/v2/enqueue` is the integration key:

```json
{
  "routing_key": "<32-hex-char integration key>"
}
```